The `between_tools` thinking type has a restriction in server-side fallback, the Claude API beta that retries a refused request on another model. The `thinking` value on a `fallbacks` entry can't have that type. When a Claude Sonnet 5.5 request that uses `between_tools` falls back to Claude Sonnet 5, the attempt runs with this setting and returns no thinking text:

```json
{"thinking": {"type": "disabled"}}
```